During code review on a Ruby event-ticketing service, someone proposes wrapping every Claude API call in a custom try-again block. A colleague asks what the client library already does on its own.

By default, the Anthropic Ruby SDK retries certain errors up to two times, which makes three attempts in all. The errors it retries are:

- connection errors
- timeouts
- 408 Request Timeout
- 409 Conflict
- 429 Too Many Requests
- 5xx server errors

A plain `Anthropic::Client.new` has this behavior with no extra setup, so the proposed wrapper would duplicate it for these failures. One exception applies to the status list: a response carrying an `x-should-retry` header (`true` or `false`) is handled according to that header instead of its status. If the ticketing team wants more or fewer attempts, the `max_retries` option changes the count.